The system prompt of a Claude Managed Agents agent (beta) does more for dynamic workflows than say when to start a run. Since the agent writes the workflow from what its prompt says, the prompt can also shape how the run carries out the work. Lines can add a review pass over the items, define what happens when an agent fails, pass along the date and time, or set a time limit. Add them when the job calls for them, worded for the agent's domain.